A technology journalist is checking a draft sentence claiming that anyone who contributes long enough to the Model Context Protocol (MCP) can rise to run the whole project. She wants to know who holds the last word and how that seat is filled.

The contributor ladder in SEP-2148, created on 2026-01-15, calls this role Lead Maintainer and describes it as the ultimate project authority. A Lead Maintainer has all the privileges of a Core Maintainer, namely final decision authority and governance participation. The role adds veto authority and the power to appoint Core Maintainers.

Her sentence needs correcting. The Lead Maintainer role is reserved for project founders and passes by succession only, so no contribution period leads to it. Since SEP-2148 has Final status and records the design as accepted, her article should attribute these rules to that SEP, which does not reflect later changes.